**Strange one: the login window finishes happily, then the connector for our tunneled MCP server stays disconnected in Claude Enterprise. Our auth server is internal. Ideas?**

The usual cause is a token endpoint that Claude can't reach, even though the member's browser completed sign-in. Send the token exchange through the MCP tunnel:

1. Add a tunnel route for the authorization server.
2. With an Owner (Owner or Primary Owner), set the Tunnel OAuth configuration so that **Token endpoint** uses the route's tunnel hostname. Do the same for **Registration endpoint** if you have one.
3. During a sign-in, confirm the exchange in the proxy's log.

Let your members know about the change, because they have to connect again after these steps.